A meeting-prep assistant acts for many salespeople, each with a personal login to a third-party CRM. The developer's prototype pulls a token out of the app's database and passes it along whenever a session begins, which gets clumsier with every new user.

Vaults in Claude Managed Agents are designed for credentials of this kind. A vault is a store of per-user credentials for third-party services. You register the credentials once, and afterwards you reference them by ID when you create a session.

The assistant's flow splits into two moments. When a salesperson connects the CRM, the app registers that person's credentials. Each time the salesperson asks for a briefing, the app creates a session and supplies the ID, so the credential itself doesn't have to be handed over again.